Eight hundred talk proposals have been scored, and the developer of a conference-planning tool wants to see the steps that the agent laid out for its helpers. She is unsure how to ask without triggering a second scoring pass.

Those steps are a dynamic workflow in Claude Managed Agents (beta), and a fixed `user.message` retrieves them. It goes out after the work is done, meaning no workflow run is open and `session.status_idle` has arrived with `stop_reason.type` equal to `end_turn`. With the TypeScript SDK:

```typescript
await client.beta.sessions.events.send(session.id, {
  events: [{
    type: "user.message",
    content: [{
      type: "text",
      text: "Print the workflow that you started the run with, word for word, in one code block. Do not start another run.",
    }],
  }],
});
```

The last sentence matters because a new run would have a new workflow. Sending the message is a paid turn, and the printed text is the agent's copy from its own context.